# Questions security reviewers ask about the unified Claude experience

These answers cover the new unified Claude experience on Enterprise plans. It appears in admin settings as Chat and Cowork unified and lets a chat continue in an Anthropic-managed cloud sandbox when a task needs to run code or handle files.

**What do we have to review?**
Most teams assess two familiar components, Claude chat and Cowork in the cloud. If your review of Cowork in the cloud has already started, it carries over.

**Where is the experience switched on, and is there a record?**
The organization-wide switch is in Organization settings > Capabilities. Changes to it are recorded in the activity feed.

**Can code in the sandbox reach the internet?**
Only as far as *Allow network egress* permits, and that setting is off by default for Enterprise. An admin can open it to package managers only, to a custom list of domains, or to all domains. It lives under Organization settings > Capabilities > Code execution.

**What happens when we revoke access?**
Every request is checked for access. A member whose role is removed loses the new unified Claude experience, and so does a member for whom the setting is turned off.

**Can we control which devices connect to a member's computer?**
Yes. Turning on *Require Trusted Devices* in Organization settings means that a member must verify each new device before it can remotely connect to Claude on their computer.

**Is it available for every Enterprise configuration?**
Not yet. Organizations using zero data retention (ZDR), the HIPAA-ready configuration or customer-managed encryption keys (CMEK) can't use it at this stage.